**Advice column: my model is now marked legacy**

*My app runs on Claude Opus 4.7, whose status reads "Active (legacy)". Do I need to act this week?*

No. Claude Opus 4.7 launched on April 16, 2026, remains available, and will not retire before April 16, 2027. Anthropic does recommend considering Claude Opus 5.6, the current Opus model, so begin with three steps.

**Find every reference.** Searching for `claude-opus-4-7` catches all seven platforms. That exact string is the ID on the Claude API, Microsoft Foundry, Claude Platform on AWS, and both the Google managed and Anthropic managed versions of Claude Models on Google Cloud. It also appears inside the two Bedrock IDs: `anthropic.claude-opus-4-7` for Amazon Bedrock and `global.anthropic.claude-opus-4-7` for Amazon Bedrock (bedrock-runtime).

**Weigh the gains.** Per million tokens, base input falls from $5 to $4 on Claude Opus 5.6, and output falls from $25 to $20. The reliable knowledge cutoff advances from January 2026 to October 2026. Size limits are unchanged at 1M tokens of context and 128K tokens of synchronous output.

**Test the thinking changes.** Both models use adaptive thinking, meaning the model judges how much to think while the effort parameter steers it. On Claude Opus 5.6, that thinking is always on. The Claude API default for effort also differs: `high` on Claude Opus 4.7, `medium` on Claude Opus 5.6. Requests that never set effort will therefore run at a different level after the switch.

If you meet `budget_tokens` in older code, it belongs to extended thinking, the manual mode on earlier models, and is separate from adaptive thinking.